**`/terminal-setup` and Zed keymaps before Claude Code v2.1.247**

Before v2.1.247, Claude Code's `/terminal-setup` command couldn't parse a Zed `keymap.json` that used `//` comments or trailing commas. When it met such a file, it replaced the entire contents with only its own keybinding and reported the binding as installed. If one of those earlier versions replaced your keymap, restore it from the `.bak` backup file.